**Giving Claude Code's helper agents a default model**

Subagents, agent team teammates and workflow agents in Claude Code can get a model from a per-invocation choice or from the `model` field of their definition, where `inherit` counts as a value too. Agents that receive no model through such a route use the default in `CLAUDE_CODE_SUBAGENT_MODEL`, which can hold either a full model name or an alias like `haiku`. The per-invocation choice and the definition field win over that default. To change this precedence, set `CLAUDE_CODE_SUBAGENT_MODEL_FORCE`.